**Token expired. Does `ant` refresh it for self-hosted Claude Managed Agents, or do I log in again?**

That depends on how the administrator configured the issuer entry, which is the identity provider's block under `auth.issuers` in the server's settings file. Unless renewal has been set up there, you repeat the login when the token expires:

```bash
./cma-server-admin login https://cma.example.com
```

To have the `ant` CLI renew the token instead, the administrator adds the `offline_access` scope to `login_scopes`, next to the scopes already listed:

```yaml
login_scopes: [openid, cma-server.access, offline_access]
```

The other two scopes here are example values. They stand for whatever your provider needs to issue a token whose `aud` claim appears in the entry's `audiences` list.